**Q: Someone quoted me "80 or 90%" as the average resolution rate Intercom has already measured for Fin. Accurate?**

No, that range was a forecast, not a measured average. It comes from Pedro Tabacof, Staff Machine Learning Scientist at Intercom, in Anthropic's case study on the company. He was talking about the ability of Fin, Intercom's Claude-powered AI agent, to take actions for customers, such as processing refunds and managing account changes. His words were: "This capability to handle complex workflows autonomously will take us from 50% average resolution rates to potentially 80 or 90%." The average that the case study reports as achieved is 51%.